**Python SDK: minimal example of asking Claude about a PDF that's hosted online?**

Call the Messages API with a user message whose `content` has a `document` block first and a text block with your question after it. The document's `source` has `type` set to `url` and the address in `url`.

```python
import anthropic

client = anthropic.Anthropic()
message = client.messages.create(
    model="claude-opus-5-6",
    max_tokens=1024,
    messages=[
        {
            "role": "user",
            "content": [
                {
                    "type": "document",
                    "source": {
                        "type": "url",
                        "url": "https://assets.anthropic.com/m/1cd9d098ac3e6467/original/Claude-3-Model-Card-October-Addendum.pdf",
                    },
                },
                {"type": "text", "text": "What are the key findings in this document?"},
            ],
        }
    ],
)

print(message.content)
```

URL sources aren't offered everywhere: Amazon Bedrock and Claude Models on Google Cloud (Google managed) accept base64 only. The request also fails if an organization admin has turned off PDFs by URL.